# Worked example: porting a budgeted Python call from Claude Opus 4.6 to Claude Opus 5.6

A Python service calls the Messages API on Claude Opus 4.6 with a fixed thinking budget and shows users the model's reasoning summaries:

```python
client.messages.create(
    model="claude-opus-4-6",
    max_tokens=16000,
    thinking={"type": "enabled", "budget_tokens": 10000},
    messages=[{"role": "user", "content": "..."}],
)
```

**Step 1: swap only the model ID.** With `claude-opus-5-6`, the call fails with a 400 error, because this model accepts no thinking budget:

```text
"thinking.type.enabled" is not supported for this model. Use "thinking.type.adaptive" and "output_config.effort" to control thinking behavior.
```

Budgeted requests written for Claude Opus 4.5 or 4.1 fail the same way.

**Step 2: replace the budget with effort.** The thinking type becomes `"adaptive"`, and an effort level, which controls how much the model thinks, takes over from `budget_tokens`. Don't try to convert 10000 into a level. Begin with `medium`, then compare several levels on the service's real tasks.

**Step 3: bring the summaries back.** Claude Opus 4.6 summarizes its reasoning by default when thinking is on, but Claude Opus 5.6 returns empty `thinking` blocks unless `display` is set. The value `"summarized"` returns summaries of the reasoning mixed with summaries of progress updates, the longer text written between tool calls.

```python
client.messages.create(
    model="claude-opus-5-6",
    max_tokens=16000,
    thinking={"type": "adaptive", "display": "summarized"},
    output_config={"effort": "medium"},  # or "max", "xhigh", "high", "low"
    messages=[{"role": "user", "content": "..."}],
)
```

**Step 4: check token use.** Thinking on Claude Opus 5.6 draws from the `max_tokens` limit and is charged as output tokens, whether or not its text comes back. If the service spends too much on it, move to a lower effort level.